Claude 4.7 and later models, such as Claude Opus 5.6, offer no rollback from adaptive thinking to extended thinking in the Claude API. Extended thinking is the fixed-budget mode requested with `thinking.type` set to `"enabled"`, and these models reject that value with a 400 error. A Python SDK request to one of them fails with the first argument below and should use the second form:

```python
# Rejected with a 400 error on Claude 4.7 and later
thinking={"type": "enabled", "budget_tokens": 10000}

# Adaptive thinking, depth set by effort
thinking={"type": "adaptive"}
output_config={"effort": "high"}
```